# Design note: how attributed Smart Reports appear in the Compliance API

A Smart Report has two renderings. The default one identifies no member. The attributed rendering ties usage findings to individual, identified members of the organization. Three activity types in `GET /v1/compliance/activities` describe access to the attributed rendering, each at a different level.

**Organization level.** An organization admin controls a setting that allows Smart Reports to be opened in the attributed rendering. With it off, no member can open that rendering. Each write produces `claude_insights_attribution_setting_updated`, whose optional, nullable booleans `previous_value` and `current_value` hold the setting immediately before and immediately after. Because every write is recorded, saving the existing value again yields two equal values, so the event alone does not establish a change.

**Report level.** The `claude_insights_report_sharing_updated` activity records a change in who one report is shared with. It covers which organization members may open the report by link and whether they may open the attributed rendering. An organization admin can make the change, and so can the delegate who ran the report (a member allowed to run reports on a limited scope).

**Use level.** The `claude_insights_report_attribution_viewed` activity is recorded when any of these happens:

- the report is viewed or downloaded with findings attributed to members;
- one session that the report lists is inspected from the attributed rendering;
- an organization admin is shown which members one of its recommendations suggests.

Its optional `admission_arm` field explains how the viewer got in. The values are `"admin"`, `"delegate"`, `"share_recipient"` (a member the report was shared with) and `"unspecified"`. Events recorded before the field existed leave it unset.